Where a session ran decides which part of Anthropic's Compliance API returns it. Cowork in the cloud, Claude Tag started in Slack (beta coverage), and the new projects experience (beta coverage) lead to the remote session endpoints. Cowork or Claude Code on a user's machine, or work in a Claude add-in, leads to the local session endpoints when the user is signed in with a Claude Enterprise account. A Claude Code cloud session is missing from both unless its project is in the new projects experience. One Compliance Access Key carrying `read:compliance_user_data` serves both families.